A security team at a Claude Enterprise organization doesn't need a separate hook for each product. Conversations in Claude Code, Claude Tag, Claude in Chrome, Cowork, Claude for Microsoft 365, claude.ai and the organization's other Claude products all fall under a single one, whether people work in Slack, the CLI, a desktop or mobile app, or the web. Uploaded files have narrower coverage, as the beta file checks miss some uploads and some paths by which content reaches Claude. This organization-wide allow or deny check is provided by Inference hooks.